An unattended run cannot complete the two turns and the approval that any change to the `## Plant context` block requires, so dashboard URLs are kept elsewhere. A URL only points to the user's own page and is not plant configuration, which lets a skill write it with no gate. In Anthropic's Claude for Manufacturing plugin, the chosen place is the `## Dashboards` block on the Open work page, holding a single line for each dashboard.